A project-management startup wants its planning agent to work with an issue tracker that already offers an MCP server. One developer has begun writing glue code that catches each request from the agent, forwards it to that server and relays the reply.

In Claude Managed Agents, that relay is unnecessary. MCP tools, declared with the `mcp_toolset` type, expose the capabilities of connected MCP servers to the agent, and Anthropic's orchestration layer runs them. The glue code resembles a custom tool, the kind where the application itself handles the call and returns results.

Access is granted per server via the toolset. The startup grants the planning agent access to the issue tracker's server through `mcp_toolset`, and if it later connects a calendar server, it grants access to that server separately.